`running` is one of three values that the `status` field of a `tool_result` block can take on the Claude Messages API. It tells Claude that the tool call is still in progress and accepts more results. When a call's first result has `status: "running"`, the call becomes async, so Claude carries on and your application sends the output later. The call must be to a custom tool that the request defines, and `tools` must include the wait tool (`wait_20261101`). Async tools work on Claude Opus 4.8 and newer models with no beta header of their own. An older model returns a 400 error for a running result.